**Replacing the gateway's certificate authority without the old key**

After installing the egress gateway (`cma-egress`, the proxy for sandboxes) of self-hosted Claude Managed Agents on Kubernetes, you delete `egress-ca.key`, and the certificate lasts 825 days. The missing file is no obstacle to renewal, because both the certificate authority and the gateway key get created again. Pick a time with no running sessions, and rerun the whole "Create the certificate authority and the gateway key" step. Four of its lines run `kubectl create`, and each needs an added ending, so a gateway key line finishes like this:

```bash
--from-file=gateway-key=/dev/stdin --dry-run=client -o yaml | kubectl apply -f -
```